# Review of a proposal: GitHub questions for Claude

**Proposal under review.** The author plans a chat interface in which users ask Claude things like "What open pull requests are there across all my repositories?" The plan calls GitHub's API directly and dismisses the Model Context Protocol (MCP) with the line "we already have tool use, so MCP adds nothing."

**Comment 1: the scope is understated.** Without MCP, every GitHub operation that the chat supports needs its own tool. The plan lists `get_repos` and `search_issues`, and each of those needs a schema plus a function. Each further operation adds another pair for us to create.

**Comment 2: calling the API directly does not avoid that work.** With direct calls to a service's API, we still write the tool schemas and the function implementations ourselves. An MCP Server provides both already defined, and that is where the saving in development time comes from.

**Comment 3: the line about tool use repeats a common misconception.** Tool use describes Claude calling functions to get tasks done. MCP concerns who supplies those functions, namely someone who has already implemented them in an MCP Server. The two are different and they complement each other, so having tool use is no argument against MCP.

**Comment 4: an MCP Server holds more than tools.** The plan compares only tools, but an MCP Server contains prompts and resources as well as tools.

**Requested change.** Revise the plan to compare hand-written GitHub tools against connecting to a GitHub MCP Server, and state for each option who authors the schemas and functions.